Devin handles software purchases for a home renovation firm. The sales team has asked him to link the firm's CRM, its customer relationship management system, to Claude. Before he approves the request, he wants to know which steps are involved and whether the link needs its own subscription.

The team has picked AI Social Hub by MakeBox, a plugin in the Claude marketplace. Its listing gives the setup in one sentence: "Sign in to MakeBox and connect your location; MCP access is a separate subscription."

That leaves Devin with two steps and one purchasing item. A user signs in to MakeBox, then connects the firm's CRM location, which has to be an authorized location. MCP access is a separate subscription, so Devin lists it as its own item in the request. The connected location is for social planning, contacts, conversations, calendars and deals.